The RBAC Groups API is a part of the Claude API that is restricted to Claude Enterprise organizations. Its Remove RBAC Group Member endpoint, `DELETE /v1/organizations/rbac_groups/{rbac_group_id}/members/{user_id}`, carries the same restriction, so only an organization on Claude Enterprise can use it to take a User out of an RBAC Group. Within such an organization, the endpoint still cannot touch the membership of groups that an identity provider provisioned (source type `"scim"`).